**Q: A Smart Report dropped off our report list. I thought only admins could do that. Does it mean the report was deleted?**

It may only have been archived, and admins aren't the only ones who can do it. Archiving a Smart Report, which is an aggregate analysis of the organization's usage over a date range, hides it from the organization's default report list. The Compliance API's `GET /v1/compliance/activities` feed logs this as `claude_insights_report_archived`. The action can come from an organization admin or from the delegate who ran the report, meaning a member whom the organization allowed to run reports on a limited scope. Permanent deletion of an archived report is a separate activity, `claude_insights_report_deleted`, so filter on both types with `activity_types[]` to see which occurred.